After looking over his projected math questions, a middle school teacher likes all but the second one. He wants that one changed and worries that asking will reshuffle everything else he has already approved.

He made them with Anthropic's k12-check-for-understanding skill, which can deliver a formative math check as a slide deck plus a teacher guide. Its revision rule is narrow: "To revise, change the affected slide and its place in the guide, and nothing else." For his request, Claude is told to edit the second slide and the matching part of the teacher guide, where each item appears word for word as on its slide, and to leave the rest alone. The skill also sets how the work is handed over: Claude gives the teacher the links in plain words and does not talk about tools or formats.